**Q: I just ran `quickdesign login` for the QuickDesign CLI. Where did my credentials end up, and am I right that I won't have to log in again each time the session expires?**

You're right. QuickDesign's command-line interface (`@quickdesign/cli`, a community plugin listed in the anthropics/claude-plugins-community repository) stores two tokens at login: an access token and a refresh token. Later commands use them to refresh an expired session transparently, without prompting you again.

During `quickdesign login`, the CLI opens your default browser and waits for the QuickDesign web app to hand back a token. It then writes the credentials to this file, with 0600 permissions:

```
~/.config/quickdesign/auth.json  (0600)
```